**Q: I've heard attackers can now exploit a new vulnerability within hours of its discovery, where it used to take weeks. Is that how the Kai case study sees it?**

Yes, that matches. Anthropic's case study on the cybersecurity company Kai, published on claude.com, says AI has made attackers fast. It states that the window between a vulnerability's discovery and its exploitation has shrunk from weeks to hours, and sometimes to minutes. Meanwhile, defenders face more findings than any human team can investigate. Because AI-enabled attackers move faster than human defenders can clear their backlog, the case study describes an exploitable time gap that is structurally impossible to close with human-led workflows alone.